**month-end-closer**

`month-end-closer` is the component of the Month End Closer plugin, listed in the Claude marketplace, that runs the month-end close for an entity. Its work covers accruals, roll-forwards and variance commentary, and it stages the resulting close package for controller sign-off. The plugin listing says to use it for period-end close and not for daily reconciliation.